Start from the secret in hand when you add a credential to a Claude Tag Bundle with the Claude Tag API (beta, Claude Enterprise only). A username and password pair calls for `basic`. Holding a Google Cloud service account's key file means `gcp_service_account_key`. With a private key meant for the OAuth 2.0 JSON Web Token (JWT) bearer flow, pick `oauth2_jwt_bearer`. An API key or token that travels in an HTTP header takes the `bearer` type.